Three product teams at a recruiting startup each use their own Workspace, and the controller wants to charge each team for its share of the Claude API bill. Today she splits the daily total by headcount, which nobody finds fair.

The company's existing job calls the Claude API's legacy cost report, `GET /v1/organizations/cost_report`, which can break the total down. Its optional `group_by[]` query parameter accepts any subset of two options, `"description"` and `"workspace_id"`. She can send either one or both:

```bash
curl -G https://api.anthropic.com/v1/organizations/cost_report \
    -H 'anthropic-version: 2026-10-21' \
    -H "Authorization: Bearer $ANTHROPIC_API_KEY" \
    -d 'starting_at=2025-08-01T00:00:00Z' \
    -d 'group_by[]=workspace_id' \
    -d 'group_by[]=description'
```

Once grouping is on, a day's `results` list may hold multiple cost items, so the job has to loop over the list rather than read only the first entry. For new integrations, use `GET /v1/organizations/analytics/cost`.